**Q: How do I put a cost code on a chat I'm in, and can I swap it midway?**

On Claude Enterprise, once an Owner allows a tag on chats and sessions, click "+" in the message box, select "Tags," and pick a value. You can also type `/tags` in a chat, in a new Cowork task, or in the Claude Code terminal or VS Code (2.1.345 or later). For a Cowork task that's already running, use the menu on the task's name.

A chat can have up to five tags with one value each, and a tag applies from your next message. You can change a tag, but wait until Claude finishes working. Otherwise the rest of that work may count under the new tag.